**We're about to try a different Claude model in round 3 of our eval hill-climb. How do we keep the cost numbers from using the old model's rate?**

Record `model` in each `results.jsonl` row from the API response rather than from your config. In the `/claude-api hillclimb` layout, `cost_usd` is derived row by row from `model` × `usage`, adding `judge_model` × `judge_usage` when those keys are present. Every row is priced by the model that the response named, so a swap cannot carry a stale rate forward. Your eval runner doesn't compute cost at all; it only logs the inputs:

```json
{ "prompt_id": "case_17", "rep": 0,
  "model": "claude-opus-5-6",
  "usage": {"input_tokens": 1200, "output_tokens": 480} }
```